**Clearing out notes that Claude no longer touches**

Files that Claude saves in one conversation persist into later sessions, so some may sit unused for a long while. An application should go through its storage from time to time and delete those that nobody has accessed for a long period. This practice is called memory expiration, and it is one of the security considerations for the memory tool on the Claude API. The developer owns the task, since memory files live in infrastructure the developer controls and the application executes each operation on them.